To find where a specific subject has been discussed across Slack channels, a Claude Code user can turn to the Slack plugin from Anthropic's `knowledge-work-plugins` GitHub repository. The user supplies the topic, and the plugin finds discussions about it across channels. The slash command for this search is written as follows, with `<topic>` replaced by the subject:

```
/slack:find-discussions <topic>
```